**Q: Suppose hidden characters or fake system-looking tags end up in my `MEMORY.md`. Does Claude Code pass those straight to Claude?**

Not as of Claude Code 2.1.284 (September 28, 2026), which improved how auto-memory is loaded. Auto-memory content includes the `MEMORY.md` file and the memory notes that are recalled for Claude.

The release made Claude Code neutralize two kinds of content: invisible characters, and tags that imitate Claude Code's own markup. This happens in both `MEMORY.md` and recalled memory notes, and it happens before the text reaches Claude. Run `claude --version` to confirm that your installation is 2.1.284 or later and includes the improvement.